**Two minutes decides who receives the result**

Two minutes is the dividing line for delegated work in Claude Code cloud sessions and claude.ai chats where tasks are available. A job finishing inside that window reports back to the subagent that made the call, while one running past it delivers its outcome to the main conversation. The rule covers MCP tasks (long jobs run by a Model Context Protocol server) that begin from a call by a non-fork subagent launched from the main conversation.